`bitmovin` is the hub skill for Bitmovin video infrastructure inside the Bitmovin plugin for Claude. Its description says to use it when the user mentions Bitmovin or asks about topics such as video playback, encoding, transcoding, streaming, player integration or video analytics. It is one of six skills listed for the plugin in the Claude marketplace.